**Assigning a case or recording its result inside a TestDino manual run**

Giving a test case to someone, marking its result and adjusting its elapsed time are all edits to one case within a manual execution run in TestDino. An example request is "assign TC-156 in RUN-12 to alice@example.com". The TestDino plugin's `testdino-manual-runs` skill wants the run's cases listed first and the edit made only afterwards, so Claude is told to use two tools in this order:

```text
list_run_test_cases
update_run_test_case
```